**Q: What codec, resolution and frame rate options does Zoom RTMS give me for video?**

A: The RTMS skill's manual WebSocket example in the partner-built Zoom plugin (anthropics/knowledge-work-plugins) shows five video parameters. `content_type` 3 means RAW_VIDEO. `codec` is 5=JPG, 6=PNG or 7=H.264. `resolution` is 1=SD, 2=HD, 3=FHD or 4=QHD. `fps` ranges from 1 to 30, but JPG and PNG are limited to a maximum of 5. `data_opt` 3 selects a single active speaker. The sample values ask for H.264 in HD at 25 frames per second:

```javascript
{
  content_type: 3,     // 3=RAW_VIDEO
  codec: 7,            // 5=JPG, 6=PNG, 7=H.264
  resolution: 2,       // 1=SD, 2=HD, 3=FHD, 4=QHD
  fps: 25,             // 1-30 (JPG/PNG max 5)
  data_opt: 3          // 3=Single active speaker
}
```